**Confirming the time zone of a scheduled post**

To verify that a recurring post from Claude was scheduled in the intended time zone, look at the day and time Claude actually set for it. Asking Claude in the channel for its routines, the tasks it repeats on a schedule, returns that information for each one. A team that requested a Friday digest can compare the listed time with what it expected. This listing is part of Claude Tag, which adds Claude to a channel as @Claude.